**Troubleshooting: four Claude Desktop problems addressed in v1.24012.0 (2026-07-21)**

The first three entries apply to third-party (3P) deployments. The fourth was a general change.

**A managed MCP server's identity provider serves no discovery document.** Managed MCP (Model Context Protocol) servers are the ones an administrator configures in `managedMcpServers`. This release added `oauth.authorizationUrl` and `oauth.tokenUrl` so that the endpoints could be named directly. If the sign-in callback comes from a host other than the authorization URL's host, allow it with `oauth.additionalRedirectReferrerHosts`, which shipped alongside them.

**Azure AI Foundry sign-in is stopped by a Conditional Access policy that requires a compliant device.** Set `inferenceFoundryAuthFlow` to `broker`. The option, new in this release, signed in through the operating system's native account broker on Windows or through Company Portal on macOS, so sign-in could satisfy such policies. It works on Windows and macOS only.

**The model picker shows no 1M context option for a model discovered through the gateway.** Check what the gateway returns from `/v1/models`. As of this release, the picker offered the option for gateway-discovered models that report the capability there. Adding an `inferenceModels` entry is not required.

**A custom plugin marketplace shows old contents.** Two bugs were fixed in this release: a marketplace refresh reported success before the sync had run, and re-adding an existing marketplace did not refresh its contents. Confirm that the app is on v1.24012.0 or later. The release also added an option to keep custom plugin marketplaces up to date automatically.